# The shape of a List Plugin Marketplaces response

A plugin marketplace is the place where Plugins live, and it belongs either to an organization or to one member. In the Claude API, `GET /v1/organizations/plugin_marketplaces` lists them. The endpoint belongs to the Plugins API, which serves Claude Enterprise organizations only; it is unavailable to Claude Platform (Claude Console) organizations and to those with HIPAA readiness enabled.

Success is reported as HTTP 200 with a JSON object that has two top-level fields. The first, `data`, is an array of plugin marketplace objects. The second, `next_page`, holds a pagination token or null.

Every object in `data` carries ten fields: `id`, `created_at`, `default_installation_preference`, `last_sync_ended_at`, `last_sync_read_sha`, `name`, `owner`, `source`, `sync_status` and `type`. The last of these never varies, since `type` is always `"plugin_marketplace"`.

Two of the fields record moments in time. Both `created_at` and `last_sync_ended_at` are RFC 3339 date-time strings, and a third field, `last_sync_read_sha`, identifies a Git commit. This excerpt from one object shows the formats:

```json
{
  "created_at": "2026-03-14T09:26:53.589793Z",
  "last_sync_ended_at": "2026-03-14T09:26:53.589793Z",
  "last_sync_read_sha": "9fceb02d0ae598e95dc970b74767f19372d61af8",
  "type": "plugin_marketplace"
}
```

Synchronization applies to marketplaces whose `source` is `github`, `gitlab` or `public_git`, which draw their Plugins from a connected Git repository. A marketplace that is not synchronized from a repository, such as a `manual` one whose Plugins are uploaded, has null in both `last_sync_ended_at` and `last_sync_read_sha`.